**I've been regex-parsing my agent's prose reply to pull out a pass/fail. Does the Claude Agent SDK have something sturdier?**

It does. In the Claude Agent SDK for Python, the `output_format` option takes a JSON schema, and the reply arrives on `ResultMessage.structured_output` already shaped to that schema. Your code reads fields from a JSON object and skips the text parsing. This suits scheduled agents, whose output is consumed by programs. The Claude Cookbook recipe "Build a scheduled repository reviewer" works this way: each review comes back with a review id, a verdict from a closed set, and findings that carry their own ids.